Oskar keeps five nearly identical instruction files for his review agent, one per module, differing only in the path they mention. Each fix to the wording has to be copied five times.

One Agent Skill with arguments replaces all five. A skill is a `SKILL.md` file of instructions, and skills used in Claude Code and in Claude Agent SDK sessions can receive arguments through the substitutions `$ARGUMENTS`, `$0`, and `$1`. Named arguments and the `${CLAUDE_*}` variables are supported as well. Oskar writes a single file at `.claude/skills/review-module/SKILL.md`:

```markdown
---
name: review-module
description: Review a source module for bugs and unclear code
---

Review the following module for bugs and unclear code: $ARGUMENTS
```

The path is now supplied as an argument to the skill, so the instructions themselves live in one place.